A chat interface built on Claude Managed Agents (beta) shows nothing of a long answer until the model request behind it has finished, if it reads the session event stream with the defaults. The wait exists because response text arrives in buffered `agent.message` events, one emitted after each producing request completes. To display words on screen during generation, the interface can turn on event deltas, which supply the in-progress text piece by piece for use as a live preview.